**Q: I'm building member management for Zoom Team Chat channels. It looks to me like leaving a channel and removing someone else share a scope. Have I read that correctly, and what are the rest?**

A: You have. In the Chat Channels table of the granular OAuth scopes reference in the partner-built Zoom plugin for Claude (anthropics/knowledge-work-plugins), "Remove a member" and "Leave a channel" both use `team_chat:delete:member`. Listing channel members uses `team_chat:read:list_members`, inviting channel members uses `team_chat:write:members`, and batch removing members from a channel uses `team_chat:delete:batch_members`. Each of these has an `:admin` variant. Joining a channel is different: it lists only the singular `team_chat:write:member`, with no admin variant, and it is distinct from the plural invite scope.